`limited` networking, a mode for cloud environments in Claude Managed Agents (beta), is tuned through three fields of the `networking` config. `allowed_hosts` names the hosts that the agent's sandbox may contact. `allow_mcp_servers` adds the MCP server endpoints configured on the agent, and `allow_package_managers` adds a set of public package registries and code hosts. Both booleans start out `false`, and each extends access past `allowed_hosts` only when it is `true`. This Python SDK call sets all three:

```python
environment = client.beta.environments.create(
    name="orders-agent",
    config={
        "type": "cloud",
        "networking": {
            "type": "limited",
            "allowed_hosts": ["orders.example.com"],
            "allow_mcp_servers": True,
            "allow_package_managers": True,
        },
    },
)
```